A web agency reorganized the project directories on its staging server over the weekend. On Monday, a front-end developer tries to continue Friday's conversation about a client site and gets `This session's file or folder on the host is missing or didn't pass a safety check.`

Claude Desktop shows this error in an SSH remote session when a saved Claude Code session chosen with `/resume` can't be continued. The checks go in this order, all on the host:

1. Confirm that the folder the session ran in exists.
2. Confirm that the SSH user, the account the session connects as, can enter that folder.
3. Confirm that the session's file exists under `~/.claude/projects`.
4. Check that file's owner and mode.

Because the agency moved directories around, the folder checks at the top of the list are the likely place for the developer to find the cause.